**Q: Our Claude Tag bundle has had a few plugins on it for a while, and I'm not sure all of them would still count as available to our organization. Since the update call replaces the whole list, will I be forced to drop the old ones when I add a new one?**

You won't. With the Claude API's beta Update Bundle Plugins endpoint for Claude Tag (`POST /v1/organizations/claude_tag/bundles/{bundle_id}/plugins`), a Plugin that the Bundle already holds can always be kept. Send its entry back in `plugin_ids` as it is, alongside any new Plugins.

The rule that a Plugin must be available to the organization applies to the ones that the update adds. You do have to include each existing entry you want to keep, because `plugin_ids` replaces the whole list and an entry left out of the array is no longer held.